# Timeline exercise: one afternoon in the life of a message thread

Message threads arrived on the Messages API in beta on November 2, 2026, behind the `message-threads-2026-08-12` beta header. The API kept the conversation on the server, and each later request carried only the new messages. Long conversations and agent loops gained smaller requests and a lower time to first token, which is the wait before output begins. The launch platforms were the Claude API, Claude Platform on AWS, Claude Models on Google Cloud (Anthropic managed), and Claude in Microsoft Foundry.

Here is an agent loop traced against the limits announced at that launch.

| Time | Event | Thread state |
|---|---|---|
| 14:00 | First request | The server stores the conversation |
| 14:02 | The agent sends one new message | Active; expiry moves to 14:07 |
| 14:06 | The agent sends another message | Active; expiry moves to 14:11 |
| 14:06 onward | The agent waits for a person's approval | Idle |
| 14:11 | Five minutes since the last request | Expired |
| 15:06 | One hour since last use | Deleted by this time at the latest |

The 5-minute clock ran from the most recent request, not from the first. The 1-hour figure was an upper bound on deletion, not extra working time, so an application with long pauses should keep its own copy of the history.

A loop like this also needs failure handling. After the November 4, 2026 SDK release, every API error included the API's error code, message, and details, so one cause could be handled without parsing the response body. Each code had a dedicated exception class, or a constant in Go. Using them required the latest SDK version.